**Q: We set `HTTPS_PROXY` in the shell that launches srt. I assume srt still checks resolved IPs before handing traffic to that proxy?**

It does not. In Anthropic Sandbox Runtime (srt), the resolved-address check, which keeps allowed hostnames from resolving to denied addresses such as loopback, is not evaluated for connections routed through `parentProxy`. That includes a parent proxy picked up from `HTTP_PROXY` or `HTTPS_PROXY` in srt's own environment. The same holds for `mitmProxy`. In both cases that hop resolves the name and owns its own address policy.

The check also governs only what srt's proxy dials. On macOS, `allowLocalBinding` separately lets the sandboxed process connect to loopback ports without going through the proxy at all.